Kwame has chosen a speech-to-text service for his newsroom's editorial meetings, and his Linux bot is already inside the Zoom call with raw recording started. What he lacks is the piece that carries the sound from the call to that service.

The Zoom plugin in Anthropic's knowledge-work-plugins repository handles this in its Meeting SDK Linux guide with a delegate, an object whose callback receives the audio. The delegate subclasses `IZoomSDKAudioRawDataDelegate` and overrides `onMixedAudioRawDataReceived`, which forwards the PCM data using the buffer and its length:

```cpp
class TranscriptionAudioDelegate : public IZoomSDKAudioRawDataDelegate {
    void onMixedAudioRawDataReceived(AudioRawData* data) override {
        // Send PCM data to transcription service
        sendToTranscriptionAPI(data->GetBuffer(), data->GetBufferLen());
    }
};
```

The bot registers it by subscribing through the audio helper:

```cpp
auto* audio_helper = GetAudioRawdataHelper();
audio_helper->subscribe(new TranscriptionAudioDelegate());
```